A recruiter asks what has been said about the summer internship program and gets eleven hits spread over email, chat and shared files. She would like them organized so that she can see the main threads. The knowledge-synthesis skill in Anthropic's enterprise-search plugin (knowledge-work-plugins repository) turns results from several tools into one answer, and it classes 5-15 results as a medium result set. For this tier Claude is told to group the results by theme and summarize each group, using this layout:

```
[Overall answer]

Theme 1: [summary of related results]
Theme 2: [summary of related results]

Key sources: [top 3-5 most relevant sources]
Full results: [count] items found across [sources]
```

An overall answer comes first and the theme summaries follow. The top 3-5 most relevant sources are then listed as key sources, and the last line states how many items were found across which sources.